Some customers ask for a quote by sending only a spreadsheet of line items, laid out under column headers of their own choosing and accompanied by no drawings. Claude is told to pull out the information the file actually holds and to avoid making up any drawing the customer never sent. This handling of spreadsheet-only requests for quotation comes from the customer-inquiry-intake skill in Claude for Manufacturing.